Before an employee can link Claude Code to a Claude Enterprise account, the tool has to be installed with the command that matches the operating system. On a machine running Linux, macOS or WSL, that means fetching the `install.sh` script with `curl` and piping it to `bash`:

```bash
curl -fsSL https://claude.ai/install.sh | bash
```

Administrators share this step with end users as part of the Claude Code authentication instructions.